**Eon and the Claude Compliance API**

Eon is one of the security and compliance providers with an integration built on Anthropic's Claude Compliance API. The integration provides AI governance for Claude through two capabilities: automated data classification and natural-language security queries. Enterprises use them to keep visibility and control over sensitive data shared with AI tools. The Compliance API, which lets outside platforms monitor Claude activity, is available to Claude Enterprise plans and Claude Platform customers, although conversation content (prompts and model responses) is not available through it for Claude Platform.